**Structured outputs guidance in the `/claude-api` skill**

The `/claude-api` skill in Claude Code includes guidance on structured outputs, meaning model output that is meant to match a schema. Claude Code 2.1.359, released January 5, 2027, improved that guidance for two models: code for Opus 5.6 and Sonnet 5.6 retries when the output doesn't match the schema.